**Before I hook Synapse.org up to Claude, where am I supposed to read about what happens to my data? And is there just one policy for everybody?**

The Synapse.org listing in the Claude marketplace asks anyone using an MCP server with Claude to review Anthropic's data handling policies, so that they understand how their data is processed. It does not point everyone to a single page. It gives two separate links, one for each kind of account:

- Consumer accounts: https://privacy.claude.com/en/collections/10672565-data-handling-retention
- Commercial accounts: https://privacy.claude.com/en/collections/10672411-data-handling-retention

Both collections are hosted at privacy.claude.com. Read the consumer collection if you use Claude through a consumer account, and the commercial collection if yours is a commercial account.